**Review notes: a request for a daily metrics post in Claude Tag**

A teammate drafted this new channel message for Claude Tag, which is in the channel as @Claude and connected to the team's data warehouse:

> @Claude post that chart every morning.

**The idea is supported.** Claude Tag can run a warehouse query and post the chart on a schedule. This is called a routine, and it suits a morning post as well as a number the team checks once a week.

**"That chart" has nothing to refer to.** The draft is a new message in the channel rather than a reply in a thread, so it opens a fresh conversation. It has to carry what Claude needs, including the metric and the time period.

**No format is named.** Say what each post should contain, so the posts stay short.

**No time zone is named.** A scheduled metrics post should specify one.

**The existing routines weren't checked.** Before adding a routine, ask Claude which ones are already set up in the channel, and it will list them. If one on the list should end, stop it by naming it.

The suggested sequence starts with a check:

> @Claude which routines are set up in this channel?

After reading the list, send the revised request:

> @Claude every morning at 9:00 Pacific Time, chart daily signups for the last 14 days from the warehouse. Post the chart with a one-line summary.

The revision names the metric, the period, the format and the time zone. To end it later, a message such as "@Claude stop the morning signups routine" identifies the routine by name.